**Keeping unauthorized callers away from MCP primitives**

To stop an unauthorized caller from reaching a tool, prompt or resource, a Model Context Protocol (MCP) server has to enforce suitable access controls on each primitive. This is mandatory (MUST) for server implementors in specification version 2026-07-28. Marking a result `"private"` does not satisfy the requirement by itself, because that value belongs to a caching hint about who may reuse a stored response. Using that hint, the `cacheScope` field, as the only protection against unauthorized access is explicitly prohibited with MUST NOT.